The developer of a crossword-clue generator deliberately sets `ANTHROPIC_PROFILE` to a made-up name, to see what new contributors will experience if they skip the login step. He wants to write down the outcome in the project's troubleshooting notes.

His notes need to cover versions, because Anthropic's `ant` CLI changed how it treats a missing profile (a profile is a named, saved login). From `ant` 2.17.0, the missing name is an error, unless `ANTHROPIC_API_KEY` or `ANTHROPIC_AUTH_TOKEN` is set. Earlier versions skip the profile without printing a note, and they don't try the active profile either. On those versions, when there is no key, token, federation or platform setting, the request goes out carrying no credential.

The remedy for contributors is the same on any version: compare the name against `ant profile list`, or create it with `ant auth login --profile <name>`.